Hana administers Claude for a company where the lawyers have a contract-review bundle that is useless clutter for everyone else. Engineering, meanwhile, has a bundle that every developer should get without having to look for it.

Plugin sharing to groups handles both cases. A plugin is an installable package of skills and connectors, and it has an org-wide availability. Admins can override that availability for specific groups, which determines who sees the plugin and who has it installed automatically.

For the contract-review plugin, Hana makes it available only to the Legal group. For the developer plugin, she sets it to auto-install for the Engineering group while it stays hidden from the rest of the company. Plugin group access works alongside the org-level skill and plugin policy settings as part of the organization's governance posture.